Ingrid's company reaches Claude through Bedrock, and its platform team supplies application inference profiles, each identified by a long ARN. In Claude Code for VS Code, she found those strings hard to tell apart when picking a model, so she kept a cheat sheet beside her editor.

The model menu became easier to read in Claude Code 2.1.334 (December 1, 2026). In the new look of the VS Code extension on Bedrock, application inference profile ARNs began showing as a model family or a short ID. The full ARN moved to the tooltip.

Ingrid can open the model menu and choose by the shorter label. When she needs to confirm the exact profile, for instance to match one that the platform team sent her, the entry's tooltip gives the complete ARN. The change applied to the new look on Bedrock.